Where a name is imported from decides whether it matters in an `anthropic` Python SDK 0.x to 1.x upgrade. A class called `Transport` in some other library is an unrelated use and stays. Imported from `anthropic`, however, both `Transport` and `ProxiesTypes` are exports that 1.x renamed or removed. Two further names share that status and are searched for too:

```bash
rg -n -F "BetaBase64PDFBlockParam" src/
rg -n -F "READ_MAX_BYTES" src/
```